**Specifying visual styling in a Claude legal memo prompt**

A prompt to Claude for a legal memo can specify how the document should look. The lawyer can tell Claude not to use its default styling and describe an alternative, for example: "Opt for elevated, elegant typography, tight spacing, and muted color instead of using your default styling." The same prompt can also ask for formatting suitable for sharing with co-counsel.